A Claude Code plugin id takes the form `<name>@<origin>`, and every plugin has one. The id appears in settings files and in the output of this command:

```bash
claude plugin list --json
```

The text after `@` identifies where Claude Code found the plugin. It is either the name of a marketplace or one of four fixed values: `inline`, `skills-dir`, `synced`, or `builtin`.